The Supabase plugin for Claude Code is used in two steps. A user first connects their Supabase account and then gives Claude prompts in natural language. Its marketplace listing suggests five examples: "List all my Supabase projects", "Run a SQL query to get all users created this month", "Generate TypeScript types for my database schema", "Show me the logs for my Edge Functions", and "Create a new migration to add an email column to the users table".